# `unsupported_request_behavior`: letting the SDK thread helper give up on a thread

A message thread (beta, Claude API) is a short-lived server-side copy of a conversation. The SDK thread helper recovers from three continue errors by itself: on `thread_not_found`, `thread_already_continued` or `thread_continue_in_flight`, it performs a replay, meaning one new create request with the full conversation. Two other errors, `thread_fingerprint_mismatch` and `thread_unsupported_request`, are passed to application code.

One option, set when the helper is created, lets the conversation proceed without the `thread` parameter.

| SDK | Option | Value |
| --- | --- | --- |
| Python | `unsupported_request_behavior` | `continue_unthreaded` |
| Ruby | `unsupported_request_behavior` | `:continue_unthreaded` |
| TypeScript, PHP | `unsupportedRequestBehavior` | `continue_unthreaded` |
| Java | `unsupportedRequestBehavior` | `CONTINUE_UNTHREADED` |
| C# | `UnsupportedRequestBehavior` | `ContinueUnthreaded` |
| Go | `UnsupportedRequestBehavior` | `BetaMessageThreadUnsupportedRequestBehaviorContinueUnthreaded` |

The setting has two effects. The helper carries on without `thread` after a `thread_unsupported_request` error. It also abandons `thread` when the first continue request following a replay fails with `thread_not_found` again, a sign that the API might be unable to store this conversation. A helper created without the setting responds to that situation by replaying on every turn.

Compaction at a token threshold, which threads accept on the Claude API, Claude Platform on AWS and Claude in Microsoft Foundry, can produce this situation. The turn after a `stop_reason: "compaction"` response gets a 404 error. The helper then replays everything, compaction block included, or stops using `thread`. Since messages precede the block in a replay, the API might not store it, and the helper ends up either replaying each turn or running unthreaded.

The SDK's beta tool runner uses a thread by default, and a runner that creates its own thread has `continue_unthreaded` on by default. To run it with no thread at all, create it with `tool_runner(..., thread=False)` in Python or `toolRunner({ ..., thread: false })` in TypeScript.